**Volunteering to guide an MCP group**

A person who wants to help steer discussion and collaboration in a Model Context Protocol (MCP) Working Group (which produces deliverables) or Interest Group (which discusses problems) can put their own name forward, and the option is open to anyone. The informal position they take is called Facilitator. It does not make them a maintainer in the MCP organization. SEP-1302, a Final proposal from 2025-08-05 whose text omits later changes, introduced the role on these terms.